**Why do cell counts show up on only some of my Office agents tool spans?**

They are specific to Excel. In telemetry that Office agents send to a custom OpenTelemetry collector, `agent.tool_execution` spans include `sheet.cells_read`, `sheet.cells_written` and `sheet.cells_copied` only on the sheet surface, where `agent.surface` is `sheet`. Spans from Word, PowerPoint and Outlook don't have them.

Excel also has its own span event, `office_agent.cell_edit_collision_total`. It appears when a user is in the middle of editing a cell while a tool tries to write, so search for that event name to find those conflicts. Custom collectors are available to Claude Enterprise organizations and to direct-provider deployments (Amazon Bedrock, Google Vertex AI, or a gateway).